**Copy-paste request: opening lines for a code-review prompt so Claude Opus 4.8 stops holding back minor or shaky findings. My setup has just one step, if that matters.**

The recommended wording for Claude Opus 4.8 begins by switching off filtering at the stage where bugs are found:

```text
Report every issue you find, including ones you are uncertain about or consider low-severity. Do not filter for importance or confidence at this stage - a separate verification step will do that.
```

A one-step setup is fine. The text mentions a separate verification step, but the prompt can be used without an actual second step. Moving confidence filtering out of the finding step often helps, though, so a later pass is worth considering if you extend the pipeline.